Resources, in Claude Managed Agents, are the files, repos and memory stores given to a session, and they are attached at startup. Vault IDs are a separate item on the session: they are references to MCP credentials. The two sit at the session level alongside the conversation, which is the session's event stream in and out.